**What's the condition attached to HIPAA eligibility for Claude structured outputs?**

Protected health information (PHI) must stay out of the JSON schema. Structured outputs are eligible for HIPAA readiness, but the Claude API compiles each schema into a grammar and caches it separately from message content. Those cached schemas don't get the same PHI protections that prompts and responses do.

Four places in a schema need particular attention: property names, `enum` values, `const` values, and `pattern` regular expressions. None of them may contain PHI. The only place where PHI should appear is message content, meaning prompts and responses, which HIPAA safeguards protect.